One Anthropic organization at a podcast-advertising marketplace is applying for a program, and a different one creates the user profiles for the marketplace's product. A developer has an AWS account to connect and access to both organizations, so he is tempted to pick whichever is signed in.

In Anthropic's Verification Portal, the reason for linking a cloud account decides which organization to link from:

- **For a program:** the organization that has the program or is applying for it.
- **To send user profile IDs:** the organization that creates the user profiles.
- **For both, from two organizations:** the Anthropic account team says which to use.

If his account serves only one purpose, the first or second rule settles it. If it serves both, he is in the third case and should ask first, because he can't move a linked account to another organization himself.